**Does `domain_read_only` in the Claude Tag API mean my API key is missing write permission?**

It does not. In the beta Claude Tag organization API, `domain_read_only` is an HTTP 400 error that describes the Bundle Domain itself: the Bundle Domain is read-only. Its details object is `BetaDomainReadOnlyErrorDetails`, with the single field `error_code: "domain_read_only"`. A key that lacks the needed scope gets a different error, `api_key_scope_missing`, with HTTP status 403. That one means the API key lacks `read:claude_tag` for a read or `write:claude_tag` for a change.